An interactive-fiction studio is trialing several recent models for branching scenes and keeps a spreadsheet where testers paste in each call by hand. The developer would prefer that every request, whichever model served it, land in the studio's monitoring tool automatically.

The Anthropic SDK can do this through OpenTelemetry, emitting a span (a record of one operation in a trace) for each request it sends. Supported models include:

- Opus: claude-opus-5, claude-opus-5-5, claude-opus-5-6
- Sonnet: claude-sonnet-5, claude-sonnet-5-5, claude-sonnet-5-6
- Haiku: claude-haiku-5-5
- Fable: claude-fable-5, claude-fable-5-1, claude-fable-5-2
- Mythos: claude-mythos-5, claude-mythos-5-1, claude-mythos-5-2, claude-mythos-preview

A trial comparing claude-fable-5-1, claude-sonnet-5-6 and claude-mythos-5-2 is covered on all three. The studio upgrades the SDK, registers a tracer provider before the first call to trace, and lets its OpenTelemetry exporter send the spans to the observability platform.